The 403 that names a blocked host is a separate problem from the restriction errors that the Claude API returns to code in a `limited` cloud sandbox of Claude Managed Agents (beta). For a blocked host, check which hosts the environment's networking configuration allows. The restriction errors, such as `Access restricted by network policy. Contact IT Administrator.`, come from the Claude API, are not fixed by allowing more hosts, and call for moving the request out of the sandbox.